A Claude Code `spawn-runner` hook written under `set -u` needs the `:-` default on variables that may be unset. In self-hosted environments, a Team and Enterprise public beta, this applies to three. The reason for the spawn request (`runner_lost` or `resumed`, for example) is in `CLAUDE_RUNNER_SPAWN_REASON`, with v2.1.318 or later on the orchestrator. A `--hook-label` label such as `size` appears as `CLAUDE_RUNNER_META_<LABEL>`, read as `"${CLAUDE_RUNNER_META_SIZE:-}"`. The creating client (`web_claude_ai`, `desktop_app`, `ios`, `scheduled_trigger`, among others) is in `CLAUDE_RUNNER_CLIENT_PLATFORM`, which this test checks safely:

```bash
[ -n "${CLAUDE_RUNNER_CLIENT_PLATFORM:-}" ]
```